Token providers let the Anthropic SDK skip the token file in Workload Identity Federation for Idira Secure Workload Access (SWA). A provider is a function you pass to the SDK, and its job is to fetch the JWT-SVID, the short-lived JWT carrying the workload's SPIFFE ID, from the SWA Agent. The token then stays in memory. Two limits apply: the function relies on a third-party SPIFFE library, and the option isn't available in every language.